A reporting engineer asks her company's CRM for all accounts and gets back only part of them. She needs to know how to collect the rest. The Salesforce REST API, as described in the salesforce plugin of Anthropic's claude-tag-plugins repository, runs SOQL, Salesforce's query language, through `GET /query` with the query in the `q` parameter. Results arrive in pages with this shape:

```
{totalSize, done, records[], nextRecordsUrl?}
```

To fetch the next page, she can call `GET /query/{queryLocator}`, or send a `GET` to `nextRecordsUrl` verbatim, because that value is already a full path. The page size can be tuned with the request header `Sforce-Query-Options: batchSize=N`, where N is between 200 and 2000.

```
Sforce-Query-Options: batchSize=2000
```